**Finding out what a feature briefly retains**

To work at all, certain features of the Claude API must hold on to a bounded technical artifact for a short time, even though they store no prompts and no outputs from Claude. The artifact in question is identified in the Details column of that feature's row in Anthropic's feature eligibility tables, which cover zero data retention and HIPAA readiness. In the eligibility column, these features carry the value "Yes (qualified)".